**Q: When my skill kicks in, it's the only one running, right? I've been writing the instructions as if Claude has nothing else to draw on.**

That assumption is mistaken. Claude can load multiple skills simultaneously, according to Anthropic's "Complete Guide to Building Skills for Claude". The guide calls this composability and names it as one of three core design principles for skills, along with progressive disclosure and portability. Its advice to builders is direct: "Your skill should work well alongside others, not assume it's the only capability available." Instructions written as though your skill were Claude's sole capability run against that advice, so revise them with the expectation that other skills may be loaded at the same time.